The general counsel of an American chemicals distributor learns that the European Commission's competition authority wants documents. He plans to withhold the advice written by his own employed lawyers, as he would at home.

The privilege-log-review skill from Anthropic's claude-for-legal repository (litigation-legal plugin) warns against that assumption. It states that under *Akzo Nobel Chemicals v. Commission* (C-550/07 P), communications with in-house counsel are not privileged in EU competition (DG COMP) proceedings. The CJEU, according to the skill, held that privilege applies only to communications with independent external lawyers. If a matter involves EU competition or state aid, in-house counsel documents are compellable.

For such matters the skill has Claude warn that in-house documents may have no privilege in the jurisdiction and flag them for review by a litigation specialist there before privilege is asserted.